`review-crew/pr-N` is the branch behind the stacked pull request of fixes that the pull request review crew (`pr-review-crew` in anthropics/claude-quickstarts) offers. The crew rewrites this branch on every run, so your own changes belong on some other branch. The crew also closes its stacked pull request itself, leaving a comment that explains why, when a later push offers the fixes as suggested changes or when no fix remains.